**A Slack channel ID is not a Bundle Target ID**

In the Claude API's beta Claude Tag endpoints, the attachment of a Bundle to a Slack channel or workspace has an identifier of its own, a string prefixed with `btgt_`. That identifier belongs to the Bundle Target and is distinct from the channel's or workspace's identifier. Get Bundle Target expects the `btgt_` string, and never the Slack one, in the final path parameter, `target_id`.